**Pinning as protection against a thinking-block 400**

Pinning, a beta capability of the Messages API's MCP connector, holds constant the tool list that Claude receives from a remote Model Context Protocol (MCP) server while a conversation is under way. It matters because the server is free to change its tools at any moment. When a list isn't pinned and does change, the following request can fail the prefix check on thinking blocks, and the API returns a 400 error. Pinning requires the `mcp-client-2026-09-15` or `mcp-client-2026-11-21` beta header.